**Who sets up an LTI platform integration, and how it is logged**

When Anthropic staff create an LTI platform integration for an organization, the Claude Compliance API's activity feed records `lti_platform_created`, and when they later change it on the organization's behalf, it records `lti_platform_updated`. Launches are logged in two steps: beginning one yields `lti_launch_initiated`, and finishing one successfully yields `lti_launch_success`. Any of these can be retrieved from `GET /v1/compliance/activities` by type.

```
GET /v1/compliance/activities?activity_types[]=lti_launch_success
```